Teaching Claude a brand's colors, type and components can begin in any conversation or in Settings. From a conversation, the path runs through the message box: + menu > Design system > New design system. The other route is Settings > Design systems, which shows the design systems available to the person and carries a New design system button. Both routes need a Pro, Max, Ultra, Team or Enterprise plan, where design systems are in beta, because Free doesn't offer them.